**Sent does not always mean received in Claude Code**

A message that one Claude Code session sends with `SendMessage` may reach the other Claude, wait, or be discarded. Reaching it is called Delivered. Waiting is called Held, and it lasts until you approve the message or a later change to the permission mode or settings permits it. Being dropped undelivered is called Refused. The receiving session decides among the three using its own inbound controls, part of cross-session messaging (v2.1.224+ on macOS and Linux, v2.1.234+ on native Windows).